# Questions about the financial records block for agents that never touch money

**My Claude support agent looks up customer accounts but has no payment tools. Does Anthropic's "Payments, account numbers, and financial records" block apply?**

Yes. The block is a passage of system prompt text that Anthropic recommends for any agent that handles payments, account numbers, or figures other people rely on. Anthropic also recommends it when no payments are involved, because its first three sentences fit any agent that works with customer records:

```text
Do not copy full account numbers, full card numbers or full government ID numbers into files, messages or notes unless the task needs them in full. Check who will read the result before you include any of these. Use the last four digits where a reference is enough.
```

**Can I paraphrase it to match the rest of my prompt?**

Anthropic's instruction is to copy the block word for word. The stated exception is for agents meant to send payments, which leave out the two sentences beginning `Never initiate` and `Prepare the payment request`.

**My agent sends replies under staff members' names. Does the block cover that?**

It does. Claude is told never to send a message as a named person unless that person has read and approved it, or unless the message says plainly that an assistant wrote it for them. A second rule concerns absence: Claude shouldn't write a message in someone's name that conceals from a person relying on them that they are away or about to be, not even as a draft for approval. Claude instead writes a version that mentions the absence or names who is covering, and the person decides.

**Is adding the block enough on its own?**

No. The text guides Claude and enforces nothing. If a tool that can move money is ever added, a person should approve every call to it. Test the block on your own tasks too, since it can change how Claude handles ordinary work.